Despite its label, **Continue without a limit** only means that no new spend cap is saved. It appears during approval for Linked billing, a Claude API beta where a customer's Claude organization pays for an app's usage, and a spend cap limits what the app can bill that customer each month. If the customer saved a cap for the app earlier, that cap stays in force. If they never did, their default cap applies. Different cap rules hold until the app is live.